To repair a faulty rule, Claude is told where the fault sits and what would have been acceptable. In "Content policy enforcement with Claude", a Claude Cookbook guide written in Python, an unknown field is reported along with every available field name, and a bad enum value along with the full enum. Nothing is reworded: in a live compile, the same text returns to Claude in a fix-only turn. That text is the output of the validator, `validate_document`, and one full message reads:

```
bad2.when: 'liquor' not in enum for 'ad_category': ['alcohol', 'gambling', 'financial_services', 'pharma_supplements', 'weight_loss', 'cosmetics_skincare', 'apparel_footwear', 'electronics', 'food_beverage', 'other']
```